**Troubleshooting: some Claude API spans are missing or show up as separate traces**

These checks apply when an OpenTelemetry destination (the saved OTLP endpoint and credentials that the Claude API sends spans to) exists, but your observability platform doesn't show what you expect.

**Nothing appears for one application.** Find the workspace where its requests or Managed Agents sessions run. The API sends spans to every enabled destination that covers that workspace, so confirm that the destination is enabled and covers it.

**Coverage is right, yet the search is empty.** Send a Messages API request from playground or your application, or start a Managed Agents session, in a covered workspace. Allow about a minute, then read the **Delivery** column on the Console's OpenTelemetry settings page. **Healthy** is the expected value; hovering over **Failing** reveals the last error. In the observability platform, the filter to use is `service.name` = `claude-platform`.

**Only some requests have spans.** Check sampling. The API takes each request's trace context from the W3C `traceparent` header, and when that header's sampled flag is off, it emits neither the request's span nor any span beneath it. With the Anthropic SDK, the flag follows your application's sampler, so your sampler's decisions reach the API side as well.

**API spans exist but sit apart from your own.** Separate traces are the default. Nesting requires the request to carry your trace context in `traceparent`.

**SDK tracing is on, but the traces still don't join.** Look at the propagator, the OpenTelemetry component that writes trace context into headers. The SDK writes `traceparent` with whichever propagator your application uses. If that is something other than W3C trace context, B3 for instance, add the W3C trace context propagator alongside it.